The Plotly Cloud plugin, which builds and deploys Plotly Dash apps from a conversation with Claude, provides nine tools. Its Claude marketplace listing gives them in alphabetical order:

- `authenticate`
- `create_app`
- `delete_app`
- `get_app_logs`
- `get_app_status`
- `get_app_thumbnail`
- `list_apps`
- `publish_app`
- `stop_app`

Three of the nine names begin with `get_app_`, and `authenticate` is the only one whose name does not mention an app.